An administrator has just handed a new hire AWS credentials and a workspace ID, and asked him to confirm from a terminal that Claude answers. His company uses Claude Platform on AWS, where the Claude Messages API can be called with curl and AWS SigV4 signing. The body below is shortened:

```bash
curl https://aws-external-anthropic.$AWS_REGION.api.aws/v1/messages \
    -H 'Content-Type: application/json' \
    -H 'anthropic-version: 2026-10-21' \
    --aws-sigv4 "aws:amz:$AWS_REGION:aws-external-anthropic" \
    --user "$AWS_ACCESS_KEY_ID:$AWS_SECRET_ACCESS_KEY" \
    -H "x-amz-security-token: $AWS_SESSION_TOKEN" \
    -H "anthropic-workspace-id: $ANTHROPIC_AWS_WORKSPACE_ID" \
    --max-time 600 \
    -d '{
          "max_tokens": 1024,
          "messages": [{"content": "Hello, world", "role": "user"}],
          "model": "claude-opus-5-5"
        }'
```

He sets `AWS_REGION`, `AWS_ACCESS_KEY_ID`, `AWS_SECRET_ACCESS_KEY`, `AWS_SESSION_TOKEN` and `ANTHROPIC_AWS_WORKSPACE_ID` first. The signing service name is `aws-external-anthropic`, matching the start of the host, and the path is `/v1/messages`. The `anthropic-workspace-id` header selects the Workspace for the request.